Crossbeam is available as a plugin in the Claude marketplace on claude.com. Its listing describes it as a way to "Explore partner data and ecosystem insights in Claude." The plugin connects a Claude workspace to Crossbeam, and the listing says this brings Ecosystem Intelligence, Crossbeam's term, into every AI workflow. The listing has an "Add to Claude" link.